**Lecture notes: client, conversation, request and turn scope in the Claude Go SDK**

Settings in the Claude Go SDK attach at different levels. Four examples show how to ask where a setting lives before writing it.

**1. The client.** The client-side refusal fallback, which lets another model serve a request that Claude Fable 5.2 (`claude-fable-5-2`) declined on policy grounds, starts with middleware from `lib/betafallback`: `option.WithMiddleware(betafallback.BetaRefusalFallbackMiddleware(...))`. When a `bedrock.With...` or `vertex.With...` option is in use, `anthropic.NewClient` must receive the middleware before that option. Placed later, or on a single call, it silently does nothing.

**2. The conversation.** The same mechanism keeps its state per conversation, supplied with `betafallback.WithBetaFallbackState(&betafallback.BetaFallbackState{})`.

**3. The request.** A prompt cache marker can be set on an individual block, but `MessageNewParams` also has a top-level `CacheControl`. Set it, and the marker lands on the last cacheable block without the developer choosing one.

**4. The turn.** Cache diagnostics use the `Diagnostics` field, which is sent on every turn with a value that changes as the conversation advances. `PreviousMessageID` names the message that came before.

```go
// turn 1 (param is the SDK's .../v2/packages/param package)
Diagnostics: anthropic.DiagnosticsParam{PreviousMessageID: param.Null[string]()},

// turn 2 and later
Diagnostics: anthropic.DiagnosticsParam{PreviousMessageID: anthropic.String(previous.ID)},
```

Turn 1 has no predecessor, yet it still needs a value. The null must be explicit because the bare literal `anthropic.DiagnosticsParam{}` sends nothing at all.